Bedrock's effort lists do not agree on Claude Mythos models. Effort controls how many tokens Claude spends when responding. For the Messages API on Amazon Bedrock, the listed Mythos models are Claude Mythos 5.1 and Claude Mythos 5. For Managed Agents on Amazon Bedrock, and for the Messages API on Amazon Bedrock (bedrock-runtime), the listed pair is Claude Mythos 5.2 and Claude Mythos 5.1 instead.